**Claude Platform on AWS, one workspace per customer. Can I lock each IAM principal to just its customer's workspace?**

Yes. Two pieces work together on Claude Platform on AWS. Each request names its workspace in a header:

```
anthropic-workspace-id: wrkspc_01JwQvzr7rXLA5AGx3HKfFUJ
```

AWS identity and access management (IAM) policies then grant or deny access to that workspace by naming its Amazon Resource Name (ARN). When every customer has a workspace, you can write policies that limit each IAM principal to one customer's workspace.

Plan for Claude Console access separately. A Console session covers the whole organization, and some Console pages bypass IAM checks.